Most runs of a data-migration agent on the Claude API finish promptly, but a few drag on. The developer adds a cutoff, sees that the wait she tracks hasn't shortened, and considers throwing the cutoff out.

She is applying the wrong test. In a measured latency search, each change is measured once against the baseline (the current setup) and marked kept, can't tell or dropped. "Kept" means it did its job on this workload. For an ordinary change, that job is a shorter wait on the chosen metric. A change that acts as a limit is judged on three other things: whether quality held, how many tasks the limit ended, and the new worst case.

She records those three with a one-line reason, and notes whether the limit costs quality or money, which would make it a trade.